Even 20,000 Claude requests can be too much for one asynchronous submission if each request carries a long prompt. The count is far below the cap of 100,000 requests, but the payload may still exceed 256 MB, which is the other cap. A large number of tiny prompts runs into the opposite limit, the request count. These two figures, 100,000 requests or 256 MB, are the per-batch limits of the Claude Message Batches API.